# Lab exercise: predict the geography and the price in Python

**Goal.** Learn how Claude Platform on AWS chooses an inference geography, meaning the set of data centers where a model may run.

**Setup.** The `AnthropicAWS` client reads `AWS_REGION` and `ANTHROPIC_AWS_WORKSPACE_ID` from the environment. Assume a workspace bound to `us-west-2` with no `default_inference_geo`. Organizations with a Zero Data Retention arrangement should check that it applies to Claude Opus 5.6 before calling that model.

```python
from anthropic import AnthropicAWS

client = AnthropicAWS()
message = client.messages.create(
    model="claude-opus-5-6",
    max_tokens=1024,
    inference_geo="us",
    messages=[{"role": "user", "content": "Hello!"}],
)
print(message)
```

**Predict each result before reading the answer.**

1. *The code runs as written.* Inference stays inside US data centers, and pricing is multiplied by 1.1x.
2. *The `inference_geo` line is deleted.* The request falls back to `global`, since the workspace has no default. Standard pricing applies, and any Anthropic-operated data center worldwide may serve it.
3. *Does `us-west-2` change answer 2?* It doesn't. The region decides which gateway endpoint the client calls and where IAM, CloudTrail and billing resources are scoped. Where the model runs is a separate matter.
4. *The line stays deleted, and a workspace `default_inference_geo` is configured.* The request now uses that default.
5. *The line is restored and the model becomes `claude-haiku-4-5`.* The call fails with a 400 error. Claude Haiku 4.5 predates Claude 4.6, the earliest generation that accepts `inference_geo`.

**Extension.** The platform offers a second workspace-level geography control, `allowed_inference_geos`, alongside `default_inference_geo`.